In-house counsel at a manufacturer is reviewing how a confidentiality agreement gets handled when it is neither clean nor unacceptable: one term differs from her team's position, and another is something the team never discussed. In Anthropic's commercial-legal plugin (claude-for-legal repository), the nda-review skill calls this YELLOW, meaning the NDA needs a lawyer's eyes on specific items.

Either of two situations produces YELLOW. One or more terms may deviate from the team's playbook without being categorical deal-breakers, or a term may appear that the playbook doesn't address at all. Her agreement has both. Claude is told to surface each item individually, so the approver can make the call on the deviating term and on the unaddressed term separately.